**Choosing a location on Anthropic-managed Google Cloud: keep `global`**

The location to use with Claude Models on Google Cloud (Anthropic managed) is `global`. A client that is given no location already uses that value, so a setup normally specifies only the project and workspace. An environment variable for the setting does exist, and the guidance is to leave it unchanged from the default: it is named `ANTHROPIC_GOOGLE_CLOUD_LOCATION`.

```bash
export ANTHROPIC_GOOGLE_CLOUD_PROJECT="my-project"
export ANTHROPIC_GOOGLE_CLOUD_WORKSPACE_ID="wrkspc_..."
# ANTHROPIC_GOOGLE_CLOUD_LOCATION unset: global applies
```